# Code review: smoke test for an MCP tunnel on two Helm clusters

**Context.** A team runs one Claude Enterprise MCP tunnel on two clusters, both at release 3.0.0 or later, which this test requires for a research preview tunnel. The proposed smoke test reads:

```bash
# Run on one cluster at any time after a member's tool call.
# Treat any 401 as a failure.
kubectl -n mcp-tunnel logs -l app.kubernetes.io/component=gateway \
  -c mcp-proxy --prefix --tail=-1 --since=2m | grep "request completed"
```

**The command is correct.** It reads the proxy container, `mcp-proxy`, and filters for completed requests. The Docker Compose counterpart is `docker compose logs --since 2m mcp-proxy | grep "request completed"`.

**"At any time" is wrong.** Run it within 2 minutes of the call, which matches `--since=2m`. Also spell out the call itself: an organization member finds the connector in their claude.ai connector settings, signs in through **Connect**, and asks Claude to use one of its tools.

**"One cluster" isn't enough.** With several clusters or hosts, the log must be read on each of them, and the member repeats the call until every one has a new line. A single install suffices only when the procedure being followed names it as the install to test.

**The `401` rule needs a condition.** The `status` field is the MCP server's response, and a `401` before sign-in is normal. The passing result is `200` or `202` at the time of the request. A different status for the call, or a missing line, starts the search for where the request failed.

**Add a matching step.** Say which line counts: the one with the connector's hostname in `request_host`.